While reading his invoice-matching agent's logs, Dmitri sees the message count drop to one in the middle of a job. He suspects that his code lost the conversation.

His agent runs on `tool_runner` in the Anthropic Python SDK (0.74.1 or later) with `compaction_control` enabled, and the drop is automatic context compaction at work. As the Claude Cookbook of November 24, 2025 describes it, once `tool_runner` detects that token usage has exceeded the threshold, it takes five steps:

1. It pauses before the next API call.
2. It injects a summary request as a user message.
3. It has Claude write a summary wrapped in `<summary></summary>` tags.
4. It replaces the entire history, including all tool results, with just that summary.
5. It resumes the task with the compressed context.

Earlier tool output that the summary omits is therefore gone. Opus 4.6 users are advised to choose server-side compaction instead.